When an MCP (Model Context Protocol) server asks the client for LLM output, it can also ask that context from MCP servers, the calling server among them, be attached to the prompt. The client MAY disregard this. The optional field for it is `includeContext` in `sampling/createMessage`, which takes `"thisServer"`, `"allServers"` or `"none"` and falls back to `"none"` when omitted. SEP-2596 deprecates `"thisServer"` and `"allServers"`, and SEP-2577 deprecates the whole sampling feature starting with protocol version 2026-07-28.